**Q: To change someone's role in our organization through the Claude platform's beta Users API, it's a POST to their user path, right?**

Yes. The endpoint is called Update User, and its job is to update a member's organization role:

```
POST /v1/organizations/users/{user_id}
```

The `{user_id}` segment identifies the member whose role you are changing. Pay attention to the method, because the same path does different things in the beta organization Users API depending on it. GET on that path retrieves the member, POST updates their organization role, and DELETE removes them from the organization. A POST to the longer path ending in `/sign_out` is a separate endpoint, Sign Out User.